Ravi, who sells commercial coffee machines, sees a number beside each prospect from his HubSpot account. He asks what scale the number is on and what goes into it.

The number comes from the scoring model in the lead-triage skill of Anthropic's small-business plugin. It is a composite score from 0 to 100, built from four dimensions, each 0–25, which are summed. The skill's HubSpot reference lays out engagement, company fit, urgency and a recency penalty, which is subtracted from the composite according to how recent the last activity was.

The skill also checks the spread before showing a ranked list. If the top and bottom composites differ by less than 10 points, the scores have not separated anything, and Claude is told to say so plainly.